**Did the update go well?**

A product manager at a recipe app company learns that the engineers pushed a change over the air last night. Before the morning meeting she wants to know whether it is crashing, how many people have it, and how large it was.

For apps that publish with EAS Update, the Expo plugin in the Claude marketplace on claude.com includes a skill named eas-update-insights, labelled "EAS service (paid)". The listing says that it checks the health of published updates through these measures:

- crash rates
- install and launch counts
- unique users
- payload size
- the split between embedded and OTA (over-the-air) users per channel

Her three questions map onto that list. Crash rates address stability, install and launch counts together with unique users address reach, and payload size addresses how large the update was.